**Four plant clocks compared, and how Claude for Manufacturing measures their drift**

The `root-cause-capa` skill in Anthropic's Claude for Manufacturing plugin includes a time-alignment reference that compares how plant systems usually record the moment of an event. A zone-naive timestamp is one that carries no timezone.

| System | Usual time basis | Characteristic of the timestamp |
|---|---|---|
| Historian | Often UTC | Often zone-naive, sampled at high frequency |
| MES (manufacturing execution system) | Usually local plant time | Attributed to a shift rather than a clock |
| ERP (enterprise resource planning) | Local | Posted at transaction time rather than event time |
| Maintenance system | Time of the technician's entry | May be hours later or the next morning |

Given these habits, the four systems will disagree about when the same event occurred. The reference singles out a one-hour daylight-saving offset as the classic case and notes that it stays invisible for exactly half the year.

A second comparison is between declared and measured timing. A declared configuration is what somebody believes about the clocks. The offset self-check, run by the plugin's `onboarding` skill, cross-correlates a single event recorded in two systems and reports the measured difference as the observed clock skew. That result shows what the clocks actually did, which is why the reference calls it the useful one.

A measured skew also counts as a finding on its own. If the alignment check reveals a drift nobody knew about, the reference considers it worth reporting to the plant's IT independently of the investigation. A historian running several minutes off has been quietly corrupting every correlation drawn from it, hand-built spreadsheet correlations included.